**I'm watching for `cmek_key_revoked` in Compliance API local session transcripts to detect a revoked customer-managed key. It never fires. Why?**

The API doesn't currently return that value. If your Claude Enterprise organization's customer-managed encryption key is unusable, `GET /v1/compliance/apps/sessions/local/{session_id}/messages` responds with 503 Service Unavailable instead of marking individual messages. Your handling for an unusable key needs to cover that 503.

`cmek_key_revoked` is a reserved `provenance.reason` for messages whose `provenance.type` is `content_unavailable`. It is meant for content encrypted under your customer-managed key when that key is unavailable, for example revoked. Leave your branch for it in place, since clients should handle it for forward compatibility, but don't depend on it today.